**A complete adaptive thinking request in Python**

*First week with the Claude API. Could someone show a whole Python call where Claude chooses how much to think but I still have a dial for depth?*

The feature you want is adaptive thinking, and the dial is effort. This request uses both on Claude Opus 5.6:

```python
client = anthropic.Anthropic()

client.messages.create(
    model="claude-opus-5-6",
    max_tokens=16000,
    thinking={"type": "adaptive"},
    output_config={"effort": "high"},
    messages=[{"role": "user", "content": "..."}],
)
```

The `thinking` argument selects adaptive mode and carries no `budget_tokens`. Effort sits in its own argument, `output_config`, and `high` is only an example, so compare levels on your own evaluations. The `max_tokens` value of 16000 has to hold both the thinking and the response text.